While reviewing work from a Claude Code cloud session, Amara has been typing notes into the chat like "in the second file, around the loop, rename that variable." Describing each spot in words is slow, and she'd like to point at the line itself.

Inline comments in the diff view do that. Amara hovers over a line, clicks the **+** that appears beside its line number, types her feedback in the comment box, and presses Enter. She can repeat this on the other lines she has notes about.

Pressing Enter in the box doesn't hand the feedback over yet. Claude gets the comments when she sends her next message, and it sees each one along with its location, so her message doesn't have to spell out where each note belongs.